Remove User is an endpoint in the Claude API that takes a member out of the organization. It uses the HTTP DELETE method on a path that ends with the ID of the User being removed:

```
DELETE /v1/organizations/users/{user_id}
```

The `{user_id}` placeholder is replaced with the member's ID. Each call targets the one User named in the path.